`` `status` and `is_error` cannot be sent together `` can show up in a Claude Messages API response even when the developer's code wrote only `status`. One source of the second field is an SDK helper that sets `is_error` on the `tool_result` block. Because a block with both fields is invalid whether `is_error` is `true` or `false`, the request gets this 400 error. For results that carry the async tools `status` field, construct the `tool_result` block by hand and don't use that helper.